**Q: One of my hookify rules is getting in the way today, but I'll want it back later. I figure I have to delete the file and recreate it, right?**

No, deleting isn't needed. A rule in the hookify plugin, from Anthropic's claude-plugins-official repository, can be switched off by setting this in the frontmatter of its `.local.md` file:

```
enabled: false
```

Setting `enabled: true` turns it on again. The footer that the `/hookify:list` command adds to its output covers the other operations as well. To modify a rule, edit its `.local.md` file directly. To delete a rule, remove that file. To create a rule, use the `/hookify` command.